**To upgrade Claude Gateway on Cloud Run, I can push a fresh image over the same tag and run `terraform apply` again, can't I?**

No. A bare re-apply under an unchanged tag does not roll a new Cloud Run revision. The Claude Gateway Terraform module in anthropics/claude-code does not build the image either, so shipping a new gateway version is partly manual. Rerun the docker build and push under a new tag, then bump `image_tag` in `terraform.tfvars` and apply. With `VERSION` set to the new tag:

```bash
docker build --platform=linux/amd64 --provenance=false \
  -f ../Dockerfile -t "us-east5-docker.pkg.dev/<project>/claude-gateway/gateway:${VERSION}" ..
docker push "us-east5-docker.pkg.dev/<project>/claude-gateway/gateway:${VERSION}"
terraform apply
```

The changed `image_tag` is what lets Terraform roll out the new version.